**Reusing existing DLP and DSPM policies on Claude Enterprise, with backfill**

Data loss prevention (DLP) and data security posture management (DSPM) policies that a security team already has can be applied to all Claude Enterprise interactions through Forcepoint's connector. Coverage includes the past as well, because historical activity is backfilled as soon as the connector is deployed. Conversations, uploaded files, generated content, and user activity all land in one unified AI governance dashboard. Forcepoint draws this data from the Claude Compliance API, which only the Primary Owner of a Claude Enterprise organization can enable.